Will Claude have file-handling libraries available when it runs Python server-side through the Claude API? Seven are ready: python-pptx, python-docx, pdfplumber, pypdf, pillow, xlsxwriter and openpyxl. Four utilities accompany them, namely sqlite3, pytz, python-dateutil and tqdm. Knowing this list matters because packages cannot be added at runtime in this environment, which is the container of the code execution tool.